Linked billing can replace a customer's own Claude API key in your app, and the Claude Platform OAuth beta attaches two costs to that move. First, you pay for the features that can't bill a customer: Message Batches, Claude Managed Agents and billable code execution. Second, the requests run in your organization, so your rate limits and your data terms are the ones that apply. Weigh both before you migrate anyone.